**Add connector: the Owner's clicks in claude.ai**

**Add connector** (or **Add**) is the button under **Organization settings > Connectors** in claude.ai where an Owner or Primary Owner begins the standard connector for an MCP server on a Claude Enterprise MCP tunnel. The Owner selects the custom connector option, picks **Web** if the dialog asks for a type, enters the connector URL, checks or enters the name, and chooses the authentication settings. **Tunnel OAuth configuration** stays off, and **Add** finishes. Beforehand, the Owner needs the connector URL, the authentication settings to choose, and any OAuth client ID.